**Background agent permissions across upgrades on macOS**

On macOS, permission grants given to Claude Code's background agents were retained from one upgrade to the next beginning with version 2.1.153 (May 28, 2026). Someone looking for those agents in the Privacy & Security settings after that release would find them listed under the name "Claude Code". This change was specific to macOS.